Starting the self-hosted Claude Managed Agents Compose stack from the terminal prepared for the `ant` CLI sends the server's Claude API calls back to the server itself. That terminal exports `ANTHROPIC_BASE_URL=http://127.0.0.1:8400`, and Compose passes the value on. Rerunning `docker compose up -d` in a terminal without the variable corrects it; for any other cause, read `docker compose logs -f cma-server`. The symptoms to recognize are turns that all fail or a readiness check that stays `degraded`.